Support agents at an online furniture shop want to go back and forth with their Slack assistant inside one thread, refining a draft reply over several messages. The shop's only backend developer is asked to make the assistant continue the same conversation.

By default, the Slack × Claude Managed Agents quickstart bridge in `anthropics/claude-quickstarts` calls `sessions.create` for every @mention, so each message reaches a new session with no memory of earlier turns. Its `skill.md` gives a two-part fix for threaded conversations.

First, cache a mapping from the Slack thread to the Managed Agents session:

```
thread_ts → session_id
```

The `thread_ts` value arrives in Slack's event payload, alongside `channel`, `ts`, `user` and `text`. Second, when a follow-up comes in for a thread already in the cache, send it to that session via `sessions.events.send` instead of calling `sessions.create`.